A sales manager at a small packaging supplier has several hundred customers stored in HubSpot, yet his account data still marks the portal as not set up. He asks whether that mark will stop him from getting a ranked call-back list.

It should not. According to the checklist of the smb-onboard skill in Anthropic's Small Business plugin, HubSpot's `get_user_details` returns an `onboarded` flag, and that flag is only a hint about HubSpot's guided setup. It is not the readiness test for `lead-triage`, the recipe that ranks open leads. The reason given is that a portal with hundreds of contacts can still report `onboarded: false`.

The actual test is a contact count. The skill tells Claude to make one `search_crm_objects` call with limit 1 and read `total`. Because the manager's portal holds contacts, the count is above zero and the recipe can run whatever the flag says.